**I connected our gateway, the check passed, and I made a bundle right there in the dialog. I figured Claude Tag could now use it across all of Slack, but it can't. What did I miss?**

You still need to choose where the bundle applies. An access bundle created in the **Connect a gateway** dialog applies nowhere until an admin picks places for it, so passing the connection check doesn't switch the gateway on in any channel.

Claude uses a gateway only in the channels where the gateway's bundle applies. Even there, the limits for channels with guests and for Slack Connect channels still hold. Once the bundle applies to a channel, also tell Claude the gateway exists by mentioning its address in the scope's custom instructions.